Guardrail breaches, convention drift, duplication, contract fidelity and correctness are the things checked when a change set is reviewed by a role agent in Thinh Le's Harness Loop plugin. The review happens once implementation is done, as the fourth of the loop's five stages. The agent that owns this stage is named `reviewer`.